**Q: When a metric is null in a claude-for-manufacturing pulse record, I'd just chart it as zero. Any problem with that?**

Yes, the pulse day record contract forbids it. A null metric is never shown as 0, and it is never shown as 1.0 either. The reader of the record draws a gap in the chart and leaves a blank in the table, labelled *not computed*, with the reason taken from the record's `gaps` list. In the contract's sample data, `oee: null` comes with this reason:

```yaml
gaps: ["downtime export did not land; availability, OEE and downtime not computed"]
```

The contract warns that plotting an incomplete day as a low day turns "we could not see it" into "it was bad." These records are written by the plugin's `morning-plant-pulse` skill.